The support lead for a writing app built on the Claude API wants a ticket to open when an enforcement action is placed on one of the app's user profiles, and to close when that action is resolved. A developer on her team needs to know what to match on.

The Claude API's beta webhooks report both moments, as `user_profile.enforcement_action_opened` and `user_profile.enforcement_action_resolved`. Each event's `data` carries `enforcement_action_id`, an ID of the form `enac_...` for the action that was opened or resolved. It also carries `user_profile_id`, the profile the action is on, along with `organization_id` and `id`.

The developer stores `enforcement_action_id` on the ticket when the opened event arrives and looks the ticket up by that value on the resolved event. These events have no `workspace_id` field, and `data.id` is deprecated, so the profile comes from `user_profile_id`.